# Plugins in the Claude Agent SDK

A plugin is a package of custom functionality that extends Claude Code and can be shared across projects. The Claude Agent SDK can load plugins programmatically from local directories, so an application written with its TypeScript or Python library can add a plugin's capabilities to its agent sessions.

## What a plugin can contain

A plugin can include four kinds of component:

- **Skills** are capabilities that Claude invokes autonomously when they are relevant. A skill can also be invoked directly with `/plugin-name:skill-name`.
- **Agents** are specialized subagents for specific tasks.
- **Hooks** are event handlers that respond to tool use and other events.
- **MCP servers** are integrations with external tools through the Model Context Protocol.

Skills therefore have two routes into a session. Claude can choose one itself because it fits the work, or the skill can be named explicitly. For a skill called `greet` in a plugin called `my-plugin`, the explicit form is `/my-plugin:greet`.

## How the SDK finds a plugin

The application lists plugins in the `plugins` option. Each entry has a `type` and a `path`, where the path is a location on the local file system. The `type` field must be `"local"`, which is the only value the SDK accepts. The list can hold several plugins from different locations.

This rule affects plugins that are distributed through a marketplace or a remote repository. Such a plugin has to be downloaded first, and the application then provides the path of the local directory that holds it.